**`Circular $ref detected`, but the schema worked yesterday**

*My tool's schema refers to itself. It was fine until I added `code_execution_20260120` to `allowed_callers`. Now I get a 400. Is the schema invalid?*

The schema is still accepted for direct tool calling, which is why it worked before. The limit is specific to programmatic tool calling on the Claude API, where Claude calls tools from code in the code execution container. A custom tool can't be enabled for it if its `input_schema` has a recursive `$ref`, meaning a reference cycle such as a self-referring schema. Listing a code execution tool version in that tool's `allowed_callers` makes the request fail with a `400 invalid_request_error`, and the message contains `Circular $ref detected`.